IT administrator Noor plans to roll out the company's internal Claude Code plugins, kept on a self-hosted GitHub, to forty laptops. She assumes that pushing a central setting will spare developers from needing any access of their own.

It will not. With the managed setting `extraKnownMarketplaces`, Claude Code registers the marketplace entry and then clones the GitHub Enterprise Server (GHES) repository using the git credentials already on each machine. The Claude Code CLI and desktop clone a GHES-hosted marketplace the same way. In both cases every user needs git access to the GHES host from their machine. Noor confirms that access first, then deploys this (GHES support requires a Team or Enterprise plan):

```json
{
  "extraKnownMarketplaces": {
    "internal-tools": {
      "source": {
        "source": "git",
        "url": "https://github.example.com/platform/claude-plugins.git"
      }
    }
  }
}
```